Two platform caveats limit what the Usage and Cost Analytics API returns. On Claude Platform on AWS, each request covers the workspaces of one region, so a full picture requires querying every region that the code uses and adding the results. On a seat-based Claude Enterprise plan, both endpoints, `GET /v1/organizations/analytics/usage` and `GET /v1/organizations/analytics/cost`, reflect usage credits only. Either caveat changes how a reported total should be read when profiling Claude spend.